**Two work-order metrics on the self-hosted runner**

Claude Code 2.1.330 added these metrics to the self-hosted runner's `/metrics`:

```
claude_code_self_hosted_runner_order_to_registered_seconds
claude_code_self_hosted_runner_order_to_first_session_seconds
```

The first gives the seconds from the moment a work order is issued until registration is accepted, and it applies to orchestrator-spawned runners. The second gives the seconds from the work order until the first session is handed over, and it applies to runners started for a session.